Model, prompt and effort are chosen one after another when cutting the cost of a Claude-powered app, so the finished combination needs a test of its own. Once prompt tuning is over and any cheaper setting from the re-probe has been promoted, effort is re-sampled near the selected value with n>=3, on held-out cases when some are available. The run is registered in advance, and its result is what gets reported. It is Step 5 of the search, called the joint confirm.